**Briefing: the documents in a social studies lesson package**

When Anthropic's `k12-lesson-plan-creation` skill (repository anthropics/k12-teacher-skills) produces a social studies lesson, Claude composes the `documents[]` array of `lesson.json`. Each document pulls registered content from the file's `shared` object through `from_shared`. Three documents are always emitted and a fourth is conditional.

**`lesson_plan`.** Only this document carries the Background-Knowledge Builder, the source-pairing rationale and the "Why chosen / Where to find it" notes, pulled in with their teacher-only keys.

**`student_materials`.** The skill requires it every time, on the grounds that social studies inquiry lessons always include written analysis questions. The worksheet opens with "See your Source Packet for Source A and Source B." Its layout has four sections:

```
sections:
  "Supporting question"    callout(student-task) from_shared:supporting_question
  "Sources"                from_shared:source_a ; from_shared:source_b
  "Analyze the sources"    for each question k:
                             group[ {type: from_shared, key: qk, label: "k"},
                                    answer_box ]
                           page_break
  "Make your claim"        group[ from_shared:exit_ticket, answer_box ~180pt ]
```

Each analysis question is grouped with its own answer box, and a page break separates the questions from the exit ticket, whose answer box is about 180pt.

**`observation_template`.** It follows the layout described in `references/math.md`, and its `fill_table` uses these headers:

```
[Student, Evidence of thinking, Instructional move]
```

**`source_packet`.** This one is added when sources are registered. It contains one `from_shared` per source and a one-line "Read these with the worksheet" note.

Two short remarks accompany the documents. The skill tells Claude to note which source collections likely hold the recommended sources, and to raise any coherence flag about the prior knowledge the lesson assumes.